**Compaction block plus thinking block: sending the reply back**

Compaction at a token threshold, configured with a 50,000-token trigger, fired on a first request of about 55,700 tokens in Anthropic's November 9, 2026 Messages API test on Claude Opus 5.5 and Claude Fable 5.2 with adaptive thinking. The reply held a compaction block followed by a thinking block. The next request returned that reply unchanged, added one new user turn, and succeeded with `prefix_mismatch_behavior` set to `"error"`. One such conversation was counted per model.